Rowan, Rocket Money's financial assistant built on Claude, will have "real walls" put around what it is, according to Aaron Dignan, the company's VP of Product & AI. He told Anthropic in a Q&A that the scope within money alone is almost endless, so the discipline for Rocket Money is staying focused rather than saying yes to everything. Dignan believes specialization is what keeps each AI agent focused and high quality.